The words of a comment on a published Claude artifact stay with the artifact, while the Compliance API feed (GET `/v1/compliance/activities`) shows who acted without including that text. Viewing an artifact's comments is logged as `claude_artifact_comments_viewed`. Posting a comment, changing whether a thread is resolved, or deleting a thread all fall under one type, with the acting user named as actor, and that type is `claude_artifact_commented`.